No mocking library is involved in the tests for a car-rental email responder. A small function takes each outgoing request and returns a prepared reply, and a fake client built around it is handed to the Claude client. With the `anthropic` Python SDK going to 1.x, the developer asks whether these tests need a process-wide redirect.

They do not. This is a transport-level fake, and it needs only the import swap from `httpx` to `httpx2`, the fork that SDK 1.x uses:

```python
import httpx2
from anthropic import Anthropic

def handler(request: httpx2.Request) -> httpx2.Response:
    ...

client = Anthropic(
    http_client=httpx2.Client(transport=httpx2.MockTransport(handler)),
)
```

The swap is required, since an old `httpx` client passed as `http_client=` raises `TypeError` at construction. The `httpx2.alias_httpx()` call is the fix for tools that patch `httpx`, such as `respx` or `vcrpy`, and this fake patches nothing.